# Troubleshooting the Anthropic Ruby SDK: errors and unexpected spans

**Symptom: `error_code` is not available on an `APIStatusError`.**
The installed SDK is probably older than 2.5.0. That release, dated 2026-11-04, introduced `#api_message`, `#error_code` and `#details` on `APIStatusError`, together with error classes for HTTP statuses and for API error codes, error details types and new error type values. From 2.5.0 on, a handler can log all three:

```ruby
# error is a rescued APIStatusError
def log_api_error(error)
  warn error.api_message
  warn error.error_code.inspect
  warn error.details.inspect
end
```

**Symptom: a request is refused with a billing-related code.**
Version 2.10.0 (2026-11-17) added `contract_spend_limit_reached` as an error code on messages, the `user_profile_billing_not_authorized` code, and codes for linked billing refusals. It also delivered the `billing_policy` request parameter, with beta support, and webhook events for external key failure and recovery.

**Symptom: a Managed Agents session reports an error type that the code does not handle.**
Two session error types, `tool_use_limit_reached_error` and `compaction_limit_reached_error`, arrived in 2.4.0 (2026-11-02). If a Managed Agents setting is missing instead, compare versions: `url_sources` in the `web_fetch` tool config dates from 1.77.0 (2026-10-07), workflows, multiagent configuration and thread status filtering from 1.78.0 (2026-10-09), and an agent's `execution_identity` from 1.79.0 (2026-10-14).

**Symptom: new spans appear in the tracing backend after an upgrade.**
This is native OpenTelemetry tracing, added in 1.79.0. An application with a global tracer provider has the SDK's spans created by that provider and exported beside its own, and the global propagator adds trace context headers to requests. Setting `ANTHROPIC_OPEN_TELEMETRY=false`, or passing `open_telemetry: false` to the client, disables it.